Halfway through, a caterer realized that the wrong season's menus had gone into a costing job. The developer sent `user.interrupt`, then searched for some other event that would kill the job.

No such event exists. The job is a workflow run, an execution of an agent-written program that runs many agents, in Claude Managed Agents (dynamic workflows, beta, header `managed-agents-2026-04-01`). Nothing a client sends as an event ends a run; `user.interrupt` stops only the agent's turn.

Archiving the session can end it. An archive that succeeds ends each open run with this result:

```json
{"type": "stopped"}
```

The archive request might instead return 400 while a run is open, possibly with `error.details.error_code` set to `"workflow_run_open"`. To keep the session, send a `user.message` asking the agent to stop its runs.